A newsroom's data-journalism agent cleans election spreadsheets on Claude Opus 5.6. The developer wants it to check its approach with another model before long analyses, and wonders whether the team's older Claude Opus 5 is allowed in that role.

It is. With the advisor tool, a Messages API beta (header `advisor-tool-2026-03-01`), the executor does the work and an advisor gives guidance. Claude Opus 5.6, Opus 5.5 and Opus 5 can each advise any of the three, so version order among them is no obstacle:

```json
{
  "model": "claude-opus-5-6",
  "tools": [
    {"type": "advisor_20260301", "name": "advisor", "model": "claude-opus-5"}
  ]
}
```

Beyond one another, these executors accept only Claude Mythos and Claude Fable at versions 5.2, 5.1 and 5. An Opus 4.x, Sonnet or Haiku model named as advisor makes an invalid pair, and the API returns a `400 invalid_request_error`.